**Our Claude add-in for Office has no "Save to claude.ai" option. How do I keep my skills when IT undoes the storage swap on my Windows machine?**

It depends on whether the skill has a current file. For a skill you uploaded and never changed, keep the original file. After the undo, you can add it to Claude for M365 again with **Upload skill**.

A skill that Claude drafted, or one you edited, has no up-to-date file. Copy its text before the undo, because the undo takes it out of the add-in: open the **Skills** menu, hover over the skill, and click the pencil icon, **Edit skill**. If your organization has turned off skill authoring, the menu offers neither action.